**`/usage` under rate limiting in Claude Code**

`/usage` is the Claude Code command that displays usage bars. Its handling of a rate-limited usage endpoint changed in Claude Code 2.1.208, released July 14, 2026. Where it had shown an error screen, the command began showing the last-known usage bars together with an "as of" note marking them as earlier figures.